Sending a confirmation for every tool-use event would be wrong in a Claude Managed Agents stream loop, since the loop confirms only calls that paused for a decision. With the Anthropic Java SDK's beta API, a one-line guard does the filtering. The developer writes `approve`, which returns the verdict and should refuse when nobody is present, and `confirm`, which posts that verdict under the call's ID. The guard passes when `evaluatedPermission()` matches `ASK` wrapped in an `Optional`.

```java
var ask = Optional.of(BetaManagedAgentsAgentEvaluatedPermission.ASK);
for (var event : stream) { // SDK 3.3.0+
    if (event.isAgentToolUse()) {
        var call = event.asAgentToolUse();
        if (call.evaluatedPermission().equals(ask)) confirm.accept(call.id(), approve(event));
    }
}
```